A developer at a logistics firm wants Claude to read small labels on warehouse diagrams. She has written a function that crops and enlarges a region, but she is tired of maintaining the code that checks each reply, runs the function, and sends the result back.

The tool runner in the Anthropic Python SDK, reached through the beta namespace as `client.beta.messages.tool_runner`, handles that exchange. The Claude Cookbook zoom-tool notebook (published November 22, 2025) uses it this way: the runner calls the zoom function whenever Claude asks for a closer look, feeds the magnified crop back, and stops when Claude answers. It also stops after `max_iterations`, a guard against runaway loops.

```python
runner = client.beta.messages.tool_runner(
    model=model,
    max_tokens=8192,
    tools=[zoom],
    messages=messages,
    max_iterations=20,
)
final = runner.until_done()
```

Here `zoom` is her function decorated with `@beta_tool`. At that date the runner did not resume turns ending in `pause_turn` itself.